The incident-response skill in Anthropic's Engineering plugin classifies incidents into four severity levels, each with criteria and a response time:

| Level | Criteria | Response Time |
|---|---|---|
| SEV1 | Service down, all users affected | Immediate, all-hands |
| SEV2 | Major feature degraded, many users affected | Within 15 min |
| SEV3 | Minor feature issue, some users affected | Within 1 hour |
| SEV4 | Cosmetic or low-impact issue | Next business day |

Claude applies this scale when assessing severity during triage.